`zdx-compare-location-experience` is a skill in the Zscaler plugin for Claude that compares digital experience across locations, departments and geolocations. It works from the data of ZDX, Zscaler's digital experience product, and identifies which offices or regions have the best and worst experience for specific applications. The plugin's `/compare-locations` command makes the same kind of comparison using ZDX.